**I read that sticky routing lasts an hour. It's been longer than that and my create requests still land on the fallback model. How?**

Each answered turn restarts the hour. On the Claude API, sticky routing begins when a message thread create request (beta), or a request without `thread`, falls back. For about an hour afterward, later create requests for that conversation that include `fallbacks` might go directly to the fallback model, with no attempt on the model you requested. The API stores none of those turns, and a busy conversation can keep extending the window.

Continue requests neither trigger sticky routing nor use it. It also doesn't apply to organizations or workspaces that use zero data retention or customer-managed encryption keys.